**The cheaper Claude configuration won our selection round, then looked shaky in the confirmation runs. Which result do we lead with?**

Lead with the confirm. In an eval-driven cost search, the headline is the number from the pre-registered confirm run, whose criteria were fixed in advance, and the selection round's number does not replace it. A measured winner on a frontier-hard eval hit this case. It scored 11 of 20 at selection, then 11, 6 and 11 across three fresh confirm runs, failing the confirm's stability clause. The honest verdict was that the cost cut was firm, mean quality was comparable within noise, and the configuration was noisier than baseline. Report each of those parts for your own result.